**`updated_at` changed. Did our deadline move?**

*Our dashboard computes the Safety Case due date from `updated_at`, since that seemed freshest.*

Switch it to `created_at`. In Enterprise Frontier Safeguards (beta), you have 7 calendar days to respond, counted from `created_at`, the UTC time when Anthropic sent the case. `updated_at` only tells you when Anthropic last updated the file. A case with `"created_at": "2026-11-23T18:42:07Z"` is due by 2026-11-30 at 18:42:07 UTC.

After closing, `status.reason.type` records what happened:

- `responded`: Anthropic has your response.
- `window_ended`: no valid response arrived within the 7 calendar days.
- `ended_by_anthropic`: Anthropic ended the case before those days were up.

`status.reason` can also be `null` when Anthropic gave no reason, and Anthropic can add values.